When an incoming demand letter has merit, or is at least debatable, a reasoned reply can protect the record, although the company is then tied to a written position. That reasoning describes the substantive response, listed as Option A in the `/demand-received` triage skill of the litigation-legal plugin in Anthropic's claude-for-legal repository. Choosing it leads to the `/demand-intake` skill, which receives pre-populated fields for preparing a counter-response letter.